Scores from an evaluation suite can look authoritative and still favor the wrong option. When a developer compares two prompts, two models or two configurations for a Claude API application, a defect in the eval yields figures that appear as solid as correct ones would. The protection is to audit the eval itself first, establishing that it is sound before accepting its ranking of the candidates. This up-front verification is known as an eval health check.